**Which effort level keeps a handbook rewrite fast?**

A developer sends an entire employee handbook to Claude Fable 5.1 for a full rewrite and wants to avoid paying, in time and output tokens, for two versions of it. That duplication can occur at the `xhigh` effort level and even more so at `max`, where a large part of the handbook may be drafted in thinking before being written out again as the answer. The level to pick is `high`, which is the recommended place to start. A step up is warranted only after the developer has measured better quality at the higher level.